**`ANTHROPIC_API_KEY` must be unset in a local worker's shell**

`ANTHROPIC_API_KEY` holds the server API key in a terminal pointed at a self-hosted Claude Managed Agents server. For a local worker experiment, open a new shell where the variable isn't set, which keeps that key out of the worker's variables. A clean shell doesn't remove the other exposure. The agent gets an unrestricted shell that runs as you, and its commands can read whatever you can read. On the machine running the quickstart stack, the keys in `.env` are among those files, so a disposable machine is preferable.